**Worked example: planning a London meetup with Claude Sonnet 5.5**

The Claude Cookbook notebook "Extended thinking with tool use" has a multiple-tool-calls example. A user runs an outdoor tech meetup in London and asks whether to move it indoors and what to open the talk with. Claude Sonnet 5.5 receives one `tools` list defining two mock tools, `weather` and `news`, and its thinking is visible while it decides which to use and in what order.

With `client = anthropic.Anthropic()` from the Anthropic Python SDK and the question stored as `user_message`, the first request enables adaptive thinking alongside the tools:

```python
response = client.messages.create(
    model="claude-sonnet-5-5",
    max_tokens=16000,
    thinking={"type": "adaptive", "display": "summarized"},
    output_config={"effort": "xhigh"},
    tools=tools,
    messages=[user_message],
)
```

The example prints `response.id`, `response.stop_reason` and `response.model`, then walks `response.content` by `block.type`. In the recorded run the stop reason was `tool_use` and there were four content blocks. The first was a `thinking` block: `block.thinking` noted that weather and news were unrelated and could be fetched at once, and `block.signature` was present. Next came a `text` block, read through `block.text`, saying that both checks would run now. The third was a `tool_use` block, a request to run a tool, with `block.name` equal to `weather` and `block.input` equal to `{'location': 'London'}`. Such blocks also carry `block.id`.

From there the program loops, starting its history from the user's original message:

```python
full_conversation = [user_message]
while response.stop_reason == "tool_use":
    full_conversation.append({"role": "assistant", "content": response.content})
    # run the requested tools, append their results, send the follow-up request
```

Each pass stores the assistant turn whole, with thinking, text and `tool_use` blocks unmodified and in their original order. It then executes the requested tools and sends a follow-up request. The loop ends once Claude stops requesting tools.